For a coding bootcamp, an instructor is building a demo trivia-night agent that banters with players while a slow question generator runs. His slides include a fact card for each Claude Platform feature used, and he has left the HIPAA line blank, guessing that it differs from feature to feature.

The demo relies on async tools in Claude Managed Agents, a beta feature turned on by setting `async_tools` to `{"type": "enabled"}` at session creation. Its HIPAA status is "Not eligible."

The restriction is not specific to async tools. It applies to all Managed Agents sub-features, so a session created without async tools is not eligible for HIPAA either. He can write one HIPAA line for everything under Managed Agents. The card's zero data retention (ZDR) line also reads "Not eligible," though that one has an exception for self-hosted Managed Agents under Legacy ZDR.